Step 2 of the privilege-log-review skill in Anthropic's claude-for-legal litigation-legal plugin goes through the privilege log entry by entry, identifying each by entry number and Bates number. A ✅ (privileged) entry gets a one-line reason, a ✅ + ⚠️ entry gets the attorney's question and the evidence each way, and a ❌ gets a one-line reason while its designation stays on the log. Each entry opens with this line:

```
Entry [N] ([Bates]): [✅ Priv | ✅ Priv + ⚠️ Flag | ❌ Not priv (assessed)]
```